Skills are recommended by Anthropic for domain expertise that a team wants to capture and share, with research methodologies, code review standards and writing guidelines given as examples. A skill is procedural knowledge that teaches Claude how to do something. Anthropic's article "Extending Claude's capabilities with skills and MCP servers" (December 19, 2025) also recommends them for workflows that should survive when team members leave, because a skill encodes institutional knowledge in reusable instructions.